**Q: Why does a self-hosted sandbox setup in Claude Managed Agents hand me two different secrets? Which goes where?**

They do different jobs on different machines. On the Claude API (Managed Agents is in beta), the environment key authenticates your worker, the process that runs tool calls, to its queue. It belongs on the worker host:

```bash
export ANTHROPIC_ENVIRONMENT_KEY="sk-ant-oat01-..."
```

The Claude API key, set as `ANTHROPIC_API_KEY`, belongs on your own machine, where it creates sessions and reads queue stats. The split matters because the agent's tool calls execute on the worker host and could read a Claude API key stored there. Keep that key off the host, and don't substitute the environment key for it when checking stats.